Turning on `caching` for the Claude API's beta advisor tool halfway through a conversation counts as editing `tools`, as does altering `model`, `max_uses` or `max_tokens`, or removing the tool. Earlier thinking blocks become invalid, and a request can be rejected with a 400 error when the executor model (the one consulting the advisor) runs the prefix check. The way forward is to have the API discard those blocks, from that request through the end of the conversation. Send the `thinking-binding-controls-2026-08-01` beta header and set `thinking.block_binding.prefix_mismatch_behavior` to `"drop_block"`.